A construction firm with Legacy zero data retention (Legacy ZDR) wants to test its internal bid drafting tool on Covered Models, the models that require data retention. Its Enterprise Frontier Safeguards (EFS, in beta) application is still in review, which can take several weeks, and the developer doesn't want to sit idle.

Unless the organization already has an exemption, it can use Covered Models only with data retention while it waits. With Legacy ZDR, the developer can turn on 30-day retention for a workspace. In that workspace, Anthropic retains prompts and responses.

Approval doesn't switch the setting off. It stays on until someone changes it on the Claude Console's Data retention page, https://platform.claude.com/data-controls/retention, so he should plan to revisit that workspace once the decision arrives.